**Do I have to install the Claude API skill myself before using it in Claude Code?**

No. The Claude API skill, which is open source, comes bundled with Claude Code, so it is among the built-in commands and Skills that ship with the product. A Skill here means an Agent Skill: a package of instructions and optional resources that Claude uses automatically when it is relevant to a request.

This bundled skill is separate from Anthropic's pre-built document Skills for PowerPoint, Excel, Word and PDF, which Claude Code does not have. For anything else you want Claude Code to know, you can add custom Skills as directories with a `SKILL.md` file under `~/.claude/skills/` or `.claude/skills/`.